**Q: New to Claude. Where do I click to hook up Microsoft 365, and how do I know it worked?**

Connecting the Microsoft 365 connector takes three steps:

1. Open the Connectors directory at https://claude.ai/customize/connectors.
2. Select **Microsoft 365** to open its page, then select the button that connects your account, such as **Connect** or **Add**.
3. If asked, choose **Personal account** or **Work or school account**, then sign in to Microsoft with that account.

After sign-in returns you to Claude, check https://claude.ai/customize/connectors/yours. Microsoft 365 appears in that list with no **Connect** button when you're connected. A work or school account needs your organization to set up the connector first. A personal account works on Free, Pro, Max, and Ultra plans and must be connected using Claude on the web.